Halfway through rolling out a new agent for a veterinary booking app, the team's CI job is cancelled. The job was running `terraform apply` with the Anthropic Terraform provider (`anthropics/anthropic`), which manages Claude Platform resources as code. Afterward, Terraform has no record of the agent, so the team assumes that nothing was created.

That assumption isn't safe. Terraform state is the record of the objects that Terraform manages, and it can fall behind reality after a failed create. With this provider, an object might exist but be missing from state in three cases:

- a server error
- a dropped connection
- an interrupted apply, like the cancelled job

An empty spot in state therefore doesn't prove that the agent is absent. The team should look for the agent before applying again, and import it if it exists.